**Carts up to 35% larger, purchases 60% more likely**

Shoppers 60% more likely to finish a purchase, and carts larger by as much as 35%, are the two figures Anthropic gives for a group of retailers. What these retailers have in common is that they run shopping agents on Claude. Anthropic states the numbers in its piece "Building commerce agents with Claude."